**Which region should I pick for the EFS bucket? Our AWS org also locks out external accounts, if that matters.**

It matters. If your AWS organization blocks outside accounts with resource control policies (RCPs), request an exception for Anthropic's AWS account early.

For Enterprise Frontier Safeguards (EFS, in beta on Claude Platform), a bucket on Amazon S3 has to be in one of the supported AWS regions, and Anthropic recommends `us-east-1`. Google Cloud Storage is the other option, again in a supported region. Settle on the cloud account and the region before you start setup. Anthropic reads and writes the bucket from its own regions, which can affect your network transfer costs.